An amateur-astronomy site uses retrieval-augmented generation (RAG): a search step pulls passages, called RAG chunks, from an article archive, and `claude-opus-5-6` answers from them. The web view should highlight single sentences, while the email digest should reference each retrieved passage whole. How should the chunks be packaged?

With the citations feature of the Claude API, document type decides it. To let Claude cite specific sentences, each RAG chunk goes into its own plain text document, which the API chunks into sentences. In Python:

```python
documents = [
    {
        "type": "document",
        "source": {"type": "text", "media_type": "text/plain", "data": chunk},
        "citations": {"enabled": True},
    }
    for chunk in rag_chunks
]
```

For the digest, the RAG chunks go into one or more custom content documents, whose content blocks the API uses as they are. That type fits when no further chunking is wanted, and also when the developer wants to customize any additional chunking.